**Buzz and the case for multi-agent tools**

Buzz is an open-source collaboration workspace for teams made up of both humans and AI agents, who work alongside one another in shared channels and threads. It is one of the end-to-end AI products built by the AI capabilities team at Block, led by Bradley Axen. Block is the company whose tools, among them Square for sellers and Cash App for consumers, help businesses and individuals take part in the economy. The same team partners with the Square and Cash App teams to build AI features that customers use.

Axen explained the need for such a workspace in an October 2026 interview with Anthropic. Model orchestration, in which a frontier model directs smaller models, had become a big part of how Block builds, and he argued that it calls for new tools. Some tools are designed around a single conversation, he said, and their interface fails to keep up when a person has 45 agents working with them all the time. Block has multi-agent workflows in Buzz, and it runs its whole code-migration setup there, with Claude Fable 5 as orchestrator. By Axen's account this gives great visibility into the team's progress.

Block's view of the future, as Axen stated it, is multiple people talking to many agents, while the organization selects efficient models for routine tasks and frontier models for bigger problems. Because he works centrally on how Block does AI, Axen wanted those selections expressed very clearly, for instance: "Use this model on high as the default for this kind of task." ("High" is an effort level.) Tools, he said, should make such choices automatically as much as possible, and experts should be able to explore when they want to.